A logistics company ships a dispatch assistant in two deployments, one on Amazon Bedrock and another on Microsoft Foundry. Both upgrade conversations midway from Claude Opus 5 to Claude Fable 5.1. The developer has started a table with one row per cloud, recording where the second model can reuse the first model's reasoning.

The table needs no platform dimension. Model switches treat preserved thinking (earlier `thinking` blocks replayed in later requests) the same way on every platform. If one model reads another's blocks, it does so on every platform that offers both models, Amazon Bedrock and Microsoft Foundry included. Since Claude Fable 5.1 reads thinking from Claude Opus 5, that holds wherever both are offered. Older notes limiting such a pairing to named platforms are out of date. Separate account rules for preserved thinking still apply alongside this.